**I already fetched `core` for the knowledge-wiki quickstart. Can I just fetch `quickstart` on top of it and let the files pile up?**

No. Empty `data_room/docs` first, then fetch the new tier. Two behaviors make this necessary. The wiki build reads whatever it finds in that folder, so leftover filings from an earlier tier would be read along with the new ones. And `fetch_data_room.py`, the script that downloads a tier's filings and converts them to provenance-stamped text, stops when it finds another tier's files there. Once the folder is empty, run:

```bash
python3 fetch_data_room.py --tier=quickstart
```

The same rule holds for any switch among `core`, `quickstart`, `mini`, `standard` and `full`.